**Users complain about occasional very long waits from our Claude API assistant. If I speed up the typical request, the bad ones improve too, right?**

Don't count on it. The typical wait and the slow tail (the small share of tasks that take far longer than the rest) respond to different levers, so a change aimed at the typical request may not address the complaint. When slow outliers are the problem, the first step is to find out why the slow tasks are slow. Pull those tasks out of your timing logs and look at what sets them apart. If they turn out to be the first request after a quiet spell, for instance, the candidates are pre-warming, a longer cache duration or keep-alives, all of which are billed.